Cost Management in Azure monitors and forecasts the costs tied to usage of Claude in Microsoft Foundry. It is one of three Azure services that cover monitoring and logging for Claude. Azure Log Analytics lets you query and analyze request/response logs, and Azure Monitor tracks API usage, latency and error rates.